**Experienced Rubyist, new to the Anthropic gem. `send` already means something in Ruby, so what did the SDK call its own send method for Claude Managed Agents?**

It is `send_`, with a trailing underscore, so a call begins `send_(`. You spotted the reason yourself: Ruby defines `Kernel#send`, and the Anthropic Ruby SDK picked a different name to avoid shadowing it. Use the underscore form everywhere in your Managed Agents code, which lives under `client.beta`.

One other name gets the same treatment. The system prompt parameter on an agent is `system_:`, chosen so that `Kernel#system` isn't shadowed either. When reviewing Ruby Managed Agents code, check both spellings: `send_(` for the method and `system_:` for the parameter.